Travelers using a trip-planning assistant see only the final itinerary. Behind the scenes, the app receives Claude's reasoning text in every streamed response and throws it away before rendering. The developer wants the stream to be faster but still needs follow-up turns, such as "swap day three," to work.

Extended thinking on the Claude API gained a `display` field on March 16, 2026, which let developers omit thinking content from responses for faster streaming. The setting was:

```
thinking.display: "omitted"
```

Thinking blocks still arrived with this value, but their `thinking` field was empty. The `signature` on each block was preserved for multi-turn continuity, which is what the follow-up turns relied on.

One expectation needs correcting before the developer promises savings to anyone. Billing was unchanged by `thinking.display: "omitted"`, so the gain was streaming speed and not a lower bill.